**Q: How does the scientific-problem-selection skill categorize kinds of research?**

Its Intuition Pumps reference, a guide to generating research ideas in the Bio-Research plugin of Anthropic's knowledge-work-plugins repository, says that research advances generally fall under one of three pillars: Perturbation, Measurement, and Theory/Computation. Each pillar has two dimensions, Logic and Technology. Broadly, the Logic side covers novel approaches and applications, while the Technology side covers building new tools, capabilities or algorithms. According to the reference, working out which of these areas resonates with a scientist can help identify that person's niche and guide the search for ideas.